A deployment script that looks up a model string by platform needs just two distinct values to cover every place Claude Sonnet 5.6 is offered. The short value serves the Claude API, Microsoft Foundry, Claude Platform on AWS, and both forms of Claude Models on Google Cloud, the Google managed one and the Anthropic managed one. For those five, the string is `claude-sonnet-5-6`. The sixth platform, Amazon Bedrock (bedrock-runtime), is the single exception, and there the script must supply the prefixed ID `global.anthropic.claude-sonnet-5-6`.